**We've run Claude in Microsoft Foundry hosted on Azure for a while and are now adding external tools. What determines which data leaves our Azure environment when the agent uses the MCP connector?**

The MCP connector's scoping controls that. The MCP connector is the integration an agent uses to call an external tool, and for Claude in Microsoft Foundry hosted on Azure, how it is scoped governs what data leaves your Azure environment. The on-demand webinar "Claude in Microsoft Foundry: Tool Integrations in Practice" covers this topic, along with the setup checks for getting the MCP connector, tool search, web search, web fetch and structured outputs running correctly the first time.